**Starting with tools off and adding only what's needed**

An agent is safer holding just the tools its job requires. The recommended pattern in the Claude Managed Agents beta is to turn the agent toolset's default off and then switch on each needed tool. You turn the default off by assigning `false` to the toolset's `default_config.enabled`. Developers working in C# or Go will find it as `DefaultConfig.Enabled`, while Java and PHP developers use `defaultConfig.enabled`.